Being unavailable to approve a step doesn't stall a whole task in Claude Duet, the proactive agent in research preview. Suppose a job includes an email to send and the agent has asked for sign-off. It displays the planned action and holds it, completes the remaining parts of the job, and returns later with the pending item. This is how Claude Duet's requests for approval work when it does check in, which isn't guaranteed in every case, such as scheduled tasks.